**Deciding when Claude reaches for a tool**

Marcus gave his finance chatbot a `get_stock_price` tool. Some users ask for prices and others just ask what a dividend is, and he has been adding or removing the tool based on keyword matching.

The `tool_choice` parameter of the beta Messages API sets how the model uses the provided tools. The model can use a specific tool, use any available tool, decide by itself or not use tools at all. For mixed questions like these, `{"type": "auto"}` fits, because the model decides whether to use tools.

The `auto` option accepts an optional `disable_parallel_tool_use` boolean. It defaults to `false`, and with `true` the model outputs at most one tool use:

```json
{"tool_choice": {"type": "auto", "disable_parallel_tool_use": true}}
```

For a turn where tools should be off, Marcus sends `{"type": "none"}`.